A team that wants to call the Claude API from a Google Cloud project, with Anthropic running the service while Google Cloud controls access and handles the bill, is looking for Claude Models on Google Cloud (Anthropic managed). Because two Google Cloud offerings for Claude models exist, the team should check that "Anthropic managed" appears in the name of the offering it uses.